After a radio station's playlist-blurb writer went from Claude Opus 4.8 to Claude Opus 5, its C# developer noticed reasoning blocks ahead of the text, though his request had never asked for any.

Leaving a setting out means different things on these models. On Opus 4.8 and Opus 4.7, omitting `Thinking` from `MessageCreateParams` meant no thinking. Claude Opus 5 has thinking on by default: omitting `Thinking` runs adaptive thinking, where Claude decides when and how much to think, exactly as if `ThinkingConfigAdaptive` had been sent.

To switch it off on Claude Opus 5 with the Anthropic C# SDK, he sets `Thinking` to a `ThinkingConfigDisabled`. One condition applies: the effort level, set with `OutputConfig.Effort`, must be `high` or lower. Combining `ThinkingConfigDisabled` with `xhigh` or `max` returns a 400. Effort on Claude Opus 5 defaults to `high`, which is within the accepted range.